Saying yes to "the plan" does not amount to approving five separate spends, so each ad change should get its own approval block and its own consent. Consent also does not last indefinitely, and once a conversation has moved elsewhere and returned, the question should be asked afresh. The ad-manager skill in Anthropic's small-business plugin gives Claude both instructions in its Change Playbook, which forbids bundling under the heading "One change, one block, one yes" and states that "A yes expires."